**The `"anthropic"` value in `allowedProviders` and Cowork**

`"anthropic"` in Claude Code's `allowedProviders` setting, which limits the API providers a managed machine may use, covers more than sessions sent to Anthropic directly. With Desktop signed in to claude.ai, a Cowork session running directly on the user's machine also counts as `"anthropic"`. Leaving the value out of an MDM policy or managed settings file causes that session to be refused. Including it permits the Cowork session and direct Anthropic sessions alike. The setting requires Claude Code v2.1.285 or later.